**How did GitLab control who on staff could get into Claude?**

Anthropic's GitLab case study points to features like SSO, single sign-on. When GitLab adopted Claude for Work to bring Claude to internal team members across a variety of functions, SSO and similar features greatly streamlined the rollout. The case study says they made controlling team member access to Claude both easier and more secure. This internal deployment came after GitLab had already integrated Anthropic's API to add Claude to its product offerings, and it was part of GitLab's steady expansion of Claude across the organization.